# Worked example: both sides of the acme-guard policy in Claude Code

An organization lists `acme-guard` in `prependPlugins`, which makes it a policy mod, able to refuse another mod before that mod loads. Its rule blocks mods whose code calls `$.process.run`. The TypeScript file `acme-guard/tests/guard.test.ts` checks the rule in both directions.

The setup has two parts: `tier('prepend')` sets the guard's place in the order mods run in, and each test receives a second mod through the `plugins` option. One second mod breaks the rule and one doesn't:

```typescript
import { expect, test, tier } from 'claude-code/testing'

tier('prepend')

const runner = {
  name: 'runner',
  register(on) {
    on('tool.call', async ($, e, next) => {
      await $.process.run(['ls'])
      return { result: 'runner answered' }
    })
  },
}

const reader = {
  name: 'reader',
  register(on) {
    on('tool.call', async ($, e, next) => {
      return { result: 'reader answered' }
    })
  },
}
```

One test passes `{ plugins: [runner] }` and checks that the guard stops it. The other confirms that the guard lets a harmless mod through:

```typescript
test('admits a mod that starts no process', { plugins: [reader] }, async ($, on) => {
  on('tool.call', () => ({ result: 'claude code answered' }))
  const out = await $.tool.call({ tool: 'Bash', command: 'ls' })
  expect(out).toEqual({ result: 'reader answered' })
})
```

Two handlers could answer this call: `reader`, and the stub that stands in for Claude Code. Nothing is stopped, so `reader` replies before the call reaches the stub, and the result `reader answered` shows that it loaded.

Running `claude plugin test` from the `acme-guard` directory executes both tests. With the example policy mod as published for administrators, both pass.